Professor Lindqvist teaches chemistry and has so far used Claude only to tidy up emails. Hallway anecdotes suggest that colleagues do much more with it, and she would like a broader picture than a few stories over coffee.

The report to read is "Anthropic Education Report: How educators use Claude". It is research on 74,000 educator conversations, and it shows how faculty use Claude in three areas: teaching, research, and building learning tools. A professor's own use can be compared with each of those areas. She can find it under "Anthropic Education Reports" in Claude Academy's "Collaborating with AI" collection, next to a separate report on how university students use Claude.